**Q: If onReceiveQueryAnswer fires in my Zoom Windows app, the AI Companion question succeeded and I can just print the answer, right?**

Not necessarily. The `IMeetingAICompanionQueryItem` delivered to that callback carries an error code. The Windows AI Companion example in the partner-built Zoom plugin (anthropics/knowledge-work-plugins) reads it with `GetErrorCode()` and displays the AI Query answer only when the value is `MeetingAICompanionQueryRequestError_OK`. For any other code, it handles the error by reading the message from `GetErrorMsg()`.

```cpp
MeetingAICompanionQueryRequestError errorCode = pQueryItem->GetErrorCode();
if (errorCode == MeetingAICompanionQueryRequestError_OK) {
    // Display answer to user
} else {
    const zchar_t* errorMsg = pQueryItem->GetErrorMsg();
}
```

`pQueryItem` is the callback's `IMeetingAICompanionQueryItem*` argument, which the example null-checks before calling anything on it.